**Q: What if Claude edits my spreadsheet and I don't like the result? Can I check its thinking first, or back out afterwards?**

Both are possible in Claude for Excel, the spreadsheet sidebar available on all paid plans. Before any edit, you can ask Claude to explain its reasoning, and you can always request that it walk through its thinking. A request might be: "Explain your reasoning before you change anything."

If a change has already been made and something doesn't look right, use undo with Cmd+Z or Ctrl+Z. Keep in mind that undo reverses most actions, so it isn't guaranteed to cover every one.